On a small team building a board-game rules helper with the Claude API, a junior developer messages the senior one: "Would caching help us answer faster?" The senior developer's habit is to open a full audit, with a questionnaire about goals and a survey of every possible change.

One question or one idea does not call for the whole latency optimization procedure. Running all of it at the asker, or steering him toward something else, is a failure mode. A question gets a paragraph, and an idea gets tried first.

For caching, the cheapest test is one request shape, with the current and changed setups timed in the same run and the cache warm. Any billed run needs a yes beforehand. If the wait sits somewhere caching can't reach, she shows that with a number. A faster timing still has to pass the project's quality eval before it counts as a win.